On her first on-call shift, Noor finds a failed configuration job for her company's Claude platform account. The log shows a rejection about staff review clashing with the company's own storage, and she has to write down how to get the job passing.

The error is `human_review_on_with_external_storage`, an HTTP 400 from the beta Workspaces API on the Claude platform. It means that the request would leave the Workspace with `inference_data_privacy.safeguards_storage` set to External Storage while `inference_data_privacy.human_review` is enabled. Anthropic doesn't offer human review of data in a customer's own storage.

Either of two changes resolves it:

1. Set `human_review` to `disabled`.
2. Set `safeguards_storage` to `internal`.

The first keeps External Storage and turns off Anthropic's human review. The second keeps human review and moves that storage setting to internal. Noor records both and asks the Workspace's owner which setting should stay.